PR Review Toolkit (`pr-review-toolkit`), Anthropic's plugin of pull request review agents, covers a troubleshooting case titled "Agent Not Triggering" in its README. The problem is that a review was requested but no agent ran. The README offers three remedies: make the request more specific, mention the agent type explicitly, and reference the specific concern, with "test coverage" as its example.